Two teams at an online retailer reach Claude through Amazon Bedrock in different ways. The returns chatbot uses the Messages API on Amazon Bedrock, and the catalog writer uses Amazon Bedrock (`bedrock-runtime`). They want a shared model that can ease off on routine turns in both services.

Per-message effort provides that control: a `role: "system"` message with empty `content` sets a new level in `output_config.effort` for later turns. It is in beta on both routes, under the value `mid-conversation-output-config-2026-07-01`, but the supported models differ.

| Model | Amazon Bedrock | `bedrock-runtime` |
| --- | --- | --- |
| Claude Fable 5.1, Claude Opus 5.5 | Listed | Listed |
| Claude Mythos 5.1 | Listed | Not listed |
| Claude Fable 5.2, Claude Mythos 5.2, Claude Opus 5.6, Claude Sonnet 5.6 | Not listed | Listed |

Only Claude Fable 5.1 and Claude Opus 5.5 appear on both. The `bedrock-runtime` team sends the beta value in the request body's `anthropic_beta` array.